# Troubleshooting: `ToolAnnotations` spellings and versions in the Python Agent SDK

`ToolAnnotations` carries behavioral hints for a tool defined with `tool()` in `claude_agent_sdk`. Two installed versions affect how it is written: the Agent SDK's and the `mcp` package's.

**A snake_case hint such as `read_only_hint=True` doesn't work.**
Check the Agent SDK version. The snake_case names need Python Agent SDK 0.2.140 or later. From that version on, the Agent SDK's class takes both spellings when setting a hint, and these two calls mean the same thing:

```python
from claude_agent_sdk import ToolAnnotations

a = ToolAnnotations(readOnlyHint=True)
b = ToolAnnotations(read_only_hint=True)
```

**Setting a hint works, but code that reads it back uses the wrong attribute.**
Reading is stricter than setting, because the attribute has to match the installed `mcp` version. On `mcp` 1.x, read `a.readOnlyHint`. On `mcp` 2.x, read `a.read_only_hint`. The attribute `.maxResultSizeChars` is the exception and reads the same way under 1.x and 2.x.

**The project is pinned below 0.2.140 and needs `maxResultSizeChars`.**
This setting is the character count up to which Claude Code leaves the tool's text result inline. It exists as a typed field only in Agent SDK 0.2.140 and later. Versions 0.1.55 through 0.2.139 lack the typed field but still let you pass `maxResultSizeChars` as a keyword argument.

**Existing code builds `mcp.types.ToolAnnotations`. Does it need rewriting?**
No. The Agent SDK accepts annotations of either type. Its own class is an extension of the MCP SDK's `mcp.types.ToolAnnotations`, and the field it adds is `maxResultSizeChars`.